**My AWS credentials are configured on this machine, yet my Rust Bedrock client for Claude doesn't pick them up. I create it with `Client::builder()`. What am I missing?**

`Client::builder()` is the cause: on a cloud platform client in the Claude API Rust SDK, it doesn't look for any credentials. Start from the platform's `Client::from_env()` or `ClientBuilder::from_env()`. Both find the default AWS credentials, or the default Google credentials on a Google platform.

The builder form lets you set options before building, as in this Amazon Bedrock client, which needs the `bedrock` Cargo feature:

```rust
let client = anthropic::platforms::bedrock_mantle::ClientBuilder::from_env()
    .region("us-east-1")
    .build()?;
```

Take the type from your platform's module under `anthropic::platforms`, since each supported platform has its own client there.